The `could not be resolved` ending of a Claude Code worktree refusal had an extra cause before v2.1.302 when git was version 2.56 or later. It also appeared when the `<path>` named after `the protected checkout` held a stray `.git` file, meaning the path on that file's `gitdir:` line didn't lead to a valid git repository. To recover, update Claude Code and retry. When the `gitdir:` path no longer exists, deleting the `.git` file and retrying is another option.